**Bare links and no async tools: find the common cause**

Two client changes on self-hosted Claude Managed Agents can come from one infrastructure decision: replacing `url` sources in user messages, because the model would see only the address and not the image or document, and leaving async tools out of new sessions. Both are needed when the server routes inference through a model gateway. Amazon Bedrock in AWS GovCloud is a second setup in which you create sessions with no async tools.